**Decision guide: browser and computer capabilities in Claude Enterprise custom roles**

Custom roles on Claude Enterprise plans define what members with the "Custom" role can use. Four capabilities concern Claude acting in a browser or on a computer. Choose among them by what the member needs Claude to do.

**The member wants Claude to work on web pages.** Grant Claude in Chrome. This is the browser extension that lets Claude browse and act on web pages on the user's behalf.

**Sites interrupt that work with human verification.** Consider "CAPTCHAs and other human checks." It lets Claude try a CAPTCHA, or another check that the user is human, in both the built-in browser and Claude in Chrome. Claude asks the user for permission before trying.

**The member wants to reach their own machine from somewhere else.** Grant Computer access. It opens the member's files, apps, and browser to scheduled tasks, Claude on the web, and Claude Mobile, and it also applies to chats in the new unified Claude experience (chat and Cowork combined) that connect to the computer. Two things fall outside it: sessions run from Claude Desktop on that same computer, and Claude Code remote control, which is its own capability.

**The member wants Claude to see the screen and operate apps.** Grant "Computer use (beta)." Claude then sees the screen and uses the apps that the user allows. It covers Chat and Cowork unified, Claude Code (the Code tab in Claude Desktop, and the terminal on a Mac), and Claude Duet for Mac. Computer use is rolling out to organizations gradually.